**The baseline in eval hill-climbing**

The baseline is the starting measurement when hill-climbing a Claude-powered app, the process of iteratively changing the app and re-running a fixed eval. It is a run of the unmodified app across the full eval set, including both train and test cases, at the chosen rep count. Reps are the number of times each prompt is repeated to tighten the score estimate. The baseline's results are recorded in two places: the `baseline/` directory and the `_state.json` file.